When several self-hosted Claude Managed Agents sessions share one filesystem, keeping their local memory files apart through permissions and isolation is up to the operator. Those files live under `/mnt/memory/`, placed there by the SDK worker (Python, TypeScript or Go), and they belong to you while the session lasts. They are only a working copy. The memory store itself and its version history remain with Anthropic. This arrangement does not arise for self-hosted environments on Claude Platform on AWS or Claude Models on Google Cloud (Anthropic managed), which lack memory store support.